**Which control to reach for first**

A newsroom tool checks draft articles for inconsistent dates and figures, and editors say it skims. The developer sees two possible fixes, changing a request setting or adding "think more" instructions, and doesn't know which comes first.

For adaptive thinking on the Claude API, where Claude decides per request whether and how long to reason, there is a recommended order. Effort comes first, because it is the main control: its levels (`low`, `medium`, `high`, `xhigh`, `max`) change how often Claude thinks and how deeply. The developer picks a level and tests it on real drafts.

Prompt guidance is the second step, for when Claude still thinks too little or too much at the chosen level. Here that could be a system prompt line such as "This task involves multistep reasoning. Think carefully before responding." No effort level guarantees a thinking block.